A sports-trivia app is adding a round about events from August and September 2026, and the developer wants to know which Claude model is more likely to know that period without being given articles.

The figure to compare is the reliable knowledge cutoff, meaning the date through which a model's knowledge is most extensive and reliable:

- June 2026: Claude Mythos 5.1, Claude Fable 5.2 and Claude Haiku 5.5
- October 2026: Claude Opus 5.6 and Claude Sonnet 5.6

Late summer 2026 falls before the cutoff of Claude Opus 5.6 and Claude Sonnet 5.6 and after that of the other three, so the developer shortlists those two. With a June 2026 model, the app would supply match reports in the prompt. Claude Mythos 5.1 also has a separate condition: only organizations verified through Anthropic's verification programs can use it.